**Creating, reading, updating and deleting Zoom whiteboards**

To make a new Zoom whiteboard, send `POST /whiteboards`, whose operation ID is `newWhiteboardCreate`; a `GET` on that path runs `ListWhiteboards` and lists all of them. Work on a single whiteboard goes through `/whiteboards/{whiteboardId}`. There, `GET` retrieves it (`GetAWhiteboard`), `PUT` changes its basic information (`UpdateAWhiteboardMetadata`), and `DELETE` removes it (`DeleteAWhiteboard`). The Zoom plugin's reference for the Zoom Whiteboard API groups these five calls under the Document tag.